**The `issue_refund` gating pattern in Python**

`issue_refund` is an example of a gated tool for a Claude API agent with async tools. It takes only `refund_id` and checks it against a store that the approval system alone fills. The agent loop copies the returned `status` and `content` into the call's `tool_result` block.

```python
# Your approval system fills this store. Nothing in the conversation can write to it.
approved_refunds: set[str] = set()


def issue_refund(refund_id: str) -> dict[str, str]:
    if refund_id not in approved_refunds:
        return {
            "status": "failed",
            "content": f"Refund {refund_id} has no approval on record. Nothing was paid.",
        }
    # Your payment code goes here. Pay each refund only once.
    # Take the amount and the payee from your own record of the refund.
    return {"status": "completed", "content": f"Refund {refund_id} is paid."}
```